A reply from Claude saying that it can't show an item's content, or can't find the item, is the expected result when a blocked Microsoft Purview label is working in the Microsoft 365 connector. To get a fair check, label a SharePoint or OneDrive file with a blocked label that applies no encryption, and have another account send an email with a blocked label. Wait several minutes after labeling and 30 minutes after any list change, then request both items. This verifies sensitivity label blocking, in beta for Enterprise plans.